**Q: Quick check: in the `/claim-chart` skill, the `doe` label only belongs on an infringement chart, not an invalidity one?**

A: Correct. The `/claim-chart` skill in Anthropic's litigation-legal plugin marks `doe` as infringement only. The label stands for the doctrine of equivalents and means the accused feature is an equivalent of the claim element, judged by function-way-result or by insubstantial differences. The restriction runs the other way for two other labels: `anticipation` and `obviousness-combination` are invalidity only, so they appear when claims are mapped against prior art. The remaining labels, such as `literal`, `partial` and `not-found`, can be used in both kinds of patent chart.